Listen first, then ask. A Python client that wants to watch a Claude Managed Agents (beta) agent handle a question has the event stream open before the question goes out. In code, that means entering `client.beta.sessions.events.stream(session_id)` as a context manager, and only within it passing a `user.message` event to `client.beta.sessions.events.send`. The loop over `stream` then reads what the session emits.

```python
question = {
    "type": "user.message",
    "content": [
        {
            "type": "text",
            "text": "Which contracts in /contracts have a change-of-control clause?",
        },
    ],
}

# Open the stream before sending.
with client.beta.sessions.events.stream(session_id) as stream:
    client.beta.sessions.events.send(session_id, events=[question])
    for event in stream:
        if event.type == "session.status_terminated":
            break
```